**Question:** One of the two certificates on our Claude Enterprise MCP tunnel expired last spring. I assume dead ones don't count, so we can register a new CA?

**Answer:** It still counts. A tunnel is limited to two certificate authorities (CAs), and an expired certificate holds its place until it's revoked. A replacement needs room for one more, so when **Certificates** lists two that aren't revoked, take the first case that matches:

1. A replacement is partway done and setup didn't stop at the two-certificate limit: continue it with the old fingerprint from your records, and make no room.
2. Two clusters or first hosts each use one of the CAs: remove one install.
3. Anything else: revoke an unused certificate.

Revoking is only for the third case, so rule out the other two first.